**Q: I've heard the Fable models block security review. Can I use Claude Fable 5.1 to look for vulnerabilities in my code, and how would I know if a request was blocked?**

You can: finding vulnerabilities in source code is permitted on Claude Fable 5.1. The model does run safety classifiers, but they wrongly flag benign requests less often than Claude Fable 5's classifiers did at launch. Such false positives have not disappeared, so check for them. A blocked request comes back with `stop_reason: "refusal"`. Three things raise the odds of a false positive: asking whether a program compiles, working in a lesser-known programming language, and using tools that return base64-encoded data into the model's context.